**Q: Skip all approvals on a Claude scheduled task: literally never asks? Anything watching in the background?**

It still asks in at least one case. **Skip all approvals** is a mode that some scheduled tasks can run in, and in that mode Claude asks before using any connector tool you've set to **Always ask**. For most other actions it goes ahead without pausing to ask you.

As for background checks, there are none for those actions: nothing checks them automatically. Since scheduled tasks run while you aren't watching, keep sensitive files, messages sent on your behalf, purchases, and other hard-to-undo actions out of them.